**Pitfall: visualizing everything simultaneously with Claude**

Visualizing everything simultaneously is a common mistake when an organization begins using Claude to turn program data into charts and dashboards. It means trying to cover every program and every kind of report from the outset. Organizations that take this route often abandon the effort once it becomes overwhelming. The alternative is to begin with a single dashboard for the most important program or campaign, and to expand after regular updates to it feel effortless.